The intent home, in Anthropic's AI-native SDLC playbook, is the shared, version-controlled place where `intent.md` proto-specs are stored. For a single product, the playbook says the simplest choice is an `intent/` folder inside the product repo, because the artifact chain then lives next to the code derived from it. A dedicated intent repository is worth its overhead only when intent spans many repositories. In a monorepo, the home is a directory.